**How can my PHP code tell a rate limit from an overload when a Claude API call fails?**

*Right now I'm searching the exception message for keywords, and it feels fragile.*

There is a property built for this. In the Anthropic PHP SDK, `\Anthropic\Core\Exceptions\APIStatusException` exposes `->type`, which exists for programmatic error classification. Its values include `"rate_limit_error"` and `"overloaded_error"`, among others, so your two cases each have their own label. Catch the exception, read the string with `$e->type?->value`, and branch on that instead of the message text. Since those two values are not the whole list, keep a general branch for the other error types.